The Usage and Cost Analytics API is where a Claude Platform developer goes to see usage and costs tracked by inference geo. Inference geo is the data residency setting that decides where model inference runs, chosen with the `inference_geo` parameter or a workspace default, and its values are `"us"` and `"global"`. The breakdown is useful because the two values are priced differently: on Claude 4.6 and later models, `"us"` costs 1.1x the standard rate across input tokens, output tokens, cache writes and cache reads, while `"global"` uses standard pricing.